A backend developer at an online shop starts most mornings the same way: a new production error has appeared overnight, and she spends an hour reading the stack trace, writing a test that fails, and preparing a fix. She wants that first pass done before she sits down.

The sentry-autofix quickstart, titled "Sentry × Claude Managed Agents: fix production errors with a pull request", does this. It lives in `managed-agents/sentry-autofix` in the anthropics/claude-quickstarts repository. Claude Managed Agents are agents that Anthropic runs, with server-side sessions and sandboxed tools. When a new error lands in Sentry, a session reads the stack trace and Seer's root cause analysis through the Sentry MCP server. It then reproduces the bug with a failing test in a clone of her repository, fixes it, and opens a pull request.